`/mnt/session/outputs/` is the directory where the agent's deliverables belong in the assistant-ui × Claude Managed Agents quickstart, a spreadsheet analyst chat app in anthropics/claude-quickstarts. Files placed there show up in the chat as download chips. Uploads travel the other way: they are mounted under `/mnt/session/uploads/`, and the user's message tells the agent the exact location. The quickstart's setup guide requires that the mounted path and the path announced in the message always be the same string.